Creating, changing, or deleting a project always triggers a request to the user first, whereas actions that only read information run seamlessly. This split between read-only and modifying actions governs how Claude operates on app projects through the Caffeine connector. One prerequisite applies before any of it: the listing in the Claude marketplace states that a caffeine.ai account is required.